Three subagents are supposedly busy on a grant-application drafting tool, yet the developer's terminal shows only the coordinator's side of things. She attached to the multiagent Claude Managed Agents session with `ant beta:sessions connect` in the `ant` CLI and suspects that events are being lost.

The terminal view is behaving as designed. In a multiagent session it follows the primary thread only. That thread includes the messages passed between the coordinator and its subagents, so she sees handoffs and replies, but the other threads are not followed.

To see every thread, she opens the browser viewer instead:

```sh
ant beta:sessions connect sesn_011CZkZAtmR3yMPDzynEDxu7 --web
```

`--web` serves the Console's session viewer from a local server on `127.0.0.1`, and unlike the terminal view it follows every thread of a multiagent session. The printed URL works once, within two minutes, and the server runs until Ctrl+C.